Removing a Claude account cannot be undone, and saved chats are out of reach once it is gone, so exporting your data first is recommended if you want to keep it. When you are ready, open Settings and go to Account. The permanent removal starts with a click on "Delete Account," after which you follow the prompts.